Claude needs one kind of context to build a renovation plan from design inspiration: uploaded images. These can be Pinterest boards, screenshots of interior design the user loves, or photos of specific elements that catch the eye. Web search is optional context for the same task. With it, Claude can find retailers that match the design style at different price points.